**We're a tiny shop with nobody doing security full-time. With AI speeding up attacks, what are we realistically supposed to do?**

Anthropic addresses this in "Preparing your security program for AI-accelerated offense." For small organizations, solo developers and open-source maintainers without a security team, Anthropic says the same risks apply but the actions are simpler. It lists four. Turn on automatic updates for your operating system, browser and every application that offers them. Prefer managed services over self-hosting. Use passkeys or hardware security keys on every account that supports them. Enable the free security tooling on your code host, such as GitHub's Dependabot, secret scanning and CodeQL, which are free for public repositories.